Older documentation on prompting may still feature techniques that were popular with earlier AI models. As of November 10, 2025, Anthropic considered some of these less necessary with models like Claude, though still useful in specific situations. Under the heading "Techniques you might have heard about", its article "Best practices for prompt engineering for 2026" covers two of them. Marking up a prompt's structure is done with XML tags, and assigning the model an expert persona is called role prompting.